**Okay, so I want a screen that feels close to a real product, where I can try out my Zoom Video SDK session in React Native. What should I actually put on it?**

For a production-like test surface, the Zoom plugin's event handling example recommends a single custom session screen. The plugin is partner-built and lives in Anthropic's knowledge-work-plugins GitHub repository. That one screen should have five things:

- join and leave actions
- local controls, meaning mute-unmute and video on-off
- device controls, meaning camera switch and speaker toggle
- video tiles for remote participants
- an event log panel with timestamps

The example calls this set a practical custom UI baseline for React Native Video SDK apps.